Local session capture for the Compliance API, which records sessions on users' machines, is tied to the Compliance API being enabled for the organization. It applies while users are signed in with their Claude Enterprise account. The session endpoints leave out Claude Code sessions authenticated with a Claude Console Developer API key. They also omit Claude Code sessions run through a third-party cloud platform such as Amazon Bedrock, Claude Models on Google Cloud (Google managed), or Microsoft Foundry.